Dispatchers at an appliance-repair company ask the agent to summarize last quarter's service tickets, and sometimes nothing shows up on their board: no row and no warning. The board adds a row only when a job is created and attaches problems to existing rows.

These jobs are dynamic workflow runs in Claude Managed Agents (beta), and the missing signal is `workflow_run.error`. It reports either an error in a run or a start that the server refused. The event has a `workflow_run_id`, which is `null` when no run was created, and an `error` object with `type` and `message`, the same fields as `result.error` on `workflow_run.status_ended`.

```python
def on_run_error(event: dict):
    error = event["error"]
    if event["workflow_run_id"] is None:
        show_banner(error["type"], error["message"])
    else:
        mark_row(event["workflow_run_id"], error)
```

In this Python handler, `show_banner` and `mark_row` belong to the board. A marked row stays tracked until `workflow_run.status_ended` arrives.